An international beekeepers' association holds its talks in a meeting embedded on its website. Amélie, the webmaster, wants her code to receive typed messages, the written version of what speakers say, and its rendering in other languages.

The Zoom Meeting SDK Web Client View, the full-page Zoom interface controlled through `ZoomMtg`, has a separate event for each kind of text. The Zoom plugin's Client View skill names three chat and communication events: `onReceiveChatMsg` for chat messages, `onReceiveTranscriptionMsg` for transcription and `onReceiveTranslateMsg` for translation. Each is subscribed to through `ZoomMtg.inMeetingServiceListener`, so Amélie registers three listeners:

```javascript
ZoomMtg.inMeetingServiceListener('onReceiveChatMsg', (data) => {
  console.log('Chat message:', data);
});

ZoomMtg.inMeetingServiceListener('onReceiveTranscriptionMsg', (data) => {
  console.log('Transcription:', data);
});

ZoomMtg.inMeetingServiceListener('onReceiveTranslateMsg', (data) => {
  console.log('Translation:', data);
});
```